**Response shape when extended thinking is on**

Extended thinking, Claude's advanced reasoning feature, changes what the Claude API sends back. Without it, the assistant message is a simple text block. Once it is enabled, the message becomes a structured response with two parts in a fixed order. A thinking block comes first and holds the reasoning process. A text block follows and holds the final answer. For the prompt "Write a short guide on recursion", the text block carries the guide itself.